**Q: Who actually puts memory store files on disk when a Claude Managed Agents session runs in my own sandbox? There's no FUSE mount showing up.**

The SDK worker does it, and no FUSE mount is involved. A self-hosted environment (`config.type: "self_hosted"`) executes tools on your infrastructure, so `EnvironmentWorker`, or its single-item method `handle_item()` / `handleItem()` / `HandleItem()`, downloads a working copy of each attached memory store and keeps that copy synced with Anthropic. The live FUSE filesystem is how cloud sessions work, where Anthropic runs the container and mounts the store itself.

This mounting exists only in the Python, TypeScript and Go SDKs, so your worker has to be built on one of those three. It isn't offered on Claude Platform on AWS or Claude Models on Google Cloud (Anthropic managed).